A grant-writing service calls the Claude API over raw HTTP from its own job runner. Long proposals get cut off at the output limit, and rerunning the prompt produces a different proposal instead of the rest of the first one.

Resumable Messages, a beta feature of the Claude API, lets one assistant turn span several requests. The SDK can resume automatically, but an application can also do it by hand. It sends a first request that enables the feature, with the `resumption-2026-10-08` beta header and `"resumption": {"type": "enabled"}`. When a response pauses, it carries a resumption token in `stop_details.resumption`. The job runner sends that token back in the next request, along with the complete blocks, and Claude continues from where it stopped. A resuming request can pause too, so the runner keeps returning the token of each paused response until the turn ends.